A request from the latest Claude Platform `ant` CLI can arrive at `https://api.anthropic.com` even though `ANTHROPIC_BASE_URL` names another host. This happens when the environment variable is ignored, no `--base-url` was passed, and the profile in use defines no `base_url`. A `--base-url` flag would have won first, and the profile's `base_url` second. This resolution order applies to API requests made with `--profile` when no key or token is piped in.